**A privileged header does not protect everywhere**

A privileged header gives no protection once the document is pasted into a place outside the privilege circle, such as a channel open to opposing counsel or vendors. Quietly adding the header and then helping send the text there is the mistake to avoid. The alternative is to flag the destination and let the user pick a privileged version for legal only, a sanitized version for the wider audience, or both versions. Anthropic's litigation-legal plugin gives Claude this instruction in its deposition-prep skill.